A team running a private registry of Model Context Protocol (MCP) servers can take advantage of the support that host applications already have by exposing the same standardized interface other registries use. Many downstream aggregators, like marketplaces, are also expected to offer that interface. It is described by the OpenAPI spec that the official MCP Registry (currently in preview) defines in addition to operating its own public REST API.